Suppose figures arrive by email and belong in an Excel model that is already open, or a letter of intent comes as an attachment and should be opened in Word with the email thread at hand. Neither job requires copying and pasting between programs. Claude can pull the numbers into the open model, and the Word document opens with the thread loaded as context. This works in a single conversation across open Office apps because Claude for Outlook, the Outlook add-in, shares its context with the Claude add-ins for Excel, PowerPoint, and Word.